A higher solve rate can come with a higher bill for each success, so an upgrade on the Claude Platform is worth testing on a developer's own tasks before switching. In Anthropic's measurements on its 478-problem SWE-bench Pro coding subset, with shipped defaults and customer billing, one upgrade gained 12 points of solved tasks while cost per solved task rose 21%. The older model in that pair was Claude Opus 4.8, and the newer, stronger and costlier one was Claude Opus 5.